**I've been burned before by hosted tools changing under me. If Anthropic updates the built-in tools in Claude Managed Agents, does my agent silently get the new ones?**

The toolset is designed to avoid that. The agent toolset in Claude Managed Agents is a versioned, static resource. When the underlying tools change, a new toolset version is created.

The version is part of the identifier that you put in your configuration:

```json
{ "type": "agent_toolset_20260401" }
```

The `_20260401` suffix on `agent_toolset_20260401` marks the version. Because that identifier names one static version of the prebuilt tools (`bash`, `read`, `web_search` and the rest), you always know exactly what you're getting.